# How to build a readable multi-turn loop with the Python Claude Agent SDK

These steps produce a Python agent that answers several linked prompts in one process and prints only what a person needs to see.

1. Import `ClaudeSDKClient` and `ClaudeAgentOptions` from `claude_agent_sdk`, along with `AssistantMessage`, `ResultMessage` and `TextBlock`.
2. Build the options, naming the tools the agent may use.
3. Open the client, send a prompt, and read its messages before sending the next one.

```python
options = ClaudeAgentOptions(allowed_tools=["Read", "Edit", "Glob", "Grep"])

async with ClaudeSDKClient(options=options) as client:
    for prompt in ["Analyze the auth module", "Now refactor it to use JWT"]:
        await client.query(prompt)
        async for message in client.receive_response():
            if isinstance(message, AssistantMessage):
                for block in message.content:
                    if isinstance(block, TextBlock):
                        print(block.text)
            elif isinstance(message, ResultMessage):
                print(message.subtype)
                if message.total_cost_usd is not None:
                    print(f"${message.total_cost_usd:.4f}")
```

Place this inside an `async` function and start it with `asyncio.run()`.

4. Filter the output. An `AssistantMessage` carries content blocks, and only the `TextBlock` items hold the prose to print. A `ResultMessage` reports a `subtype` such as `success` and a `total_cost_usd`, which can be `None`, so test it before formatting.
5. Keep one client for the whole conversation. Every `client.query()` on that instance continues the same session (the saved conversation history), so the refactoring prompt sees the earlier analysis without a session ID or `resume`. `client.receive_response()` covers the current query's messages.
6. Plan for restarts. The client's automatic tracking is meant for a single process. To pick the work up after the program exits, set `continue_conversation=True`, which reopens the most recent session in the directory without an ID. The TypeScript equivalent is `continue: true`.